**I keep hearing "multiplayer AI" and I assumed an agent was just another tool like the ones we already use. Is there a Claude Academy course that gets into this?**

There is, and it takes up that assumption directly. "Building effective human-agent teams (beta)", a beta course on Claude Academy, has a lesson titled "How is a multiplayer agent different from traditional AI tools?" The course treats the two as different things.

The surrounding material builds the conceptual picture. It covers the shift to multiplayer and why multiplayer AI matters, then what makes an agent a teammate, and then what a strong human-agent team looks like. If your question is why an agent would count as a teammate when your existing AI tools don't, those are the topics to work through.